A 10,000-token thinking budget inside a 16,000-token output limit is what a Python application on Claude Sonnet 4.6 might return to after abandoning adaptive thinking. The application switches between turns and accepts that the next Claude API request misses the prompt cache. With the Python SDK, the reverted call uses the deprecated extended thinking type `"enabled"` and the `budget_tokens` field:

```python
client = anthropic.Anthropic()

response = client.messages.create(
    model="claude-sonnet-4-6",
    max_tokens=16000,
    thinking={"type": "enabled", "budget_tokens": 10000},
    messages=[{"role": "user", "content": "What is 25% off $120?"}],
)
```

The same `thinking` value gets a 400 error from Claude 4.7 and later models.